Alice codes on a remote server over SSH from Claude Desktop and wants those sessions after her company's move from a cloud provider to Claude Enterprise.

A Code session on an SSH host migrates only if Claude Code on her computer trusts the matching folder in her home folder. For `/home/alice/work/repo` on the host, the match is `~/work/repo` locally. A migrated session becomes a session on her computer, not on the host.

Some sessions never migrate, even when the matching folder is trusted. On a Mac, that covers sessions in host folders under `/home`, which would include Alice's. On any computer, it covers sessions that continued an earlier conversation on the host with `/resume`, and sessions forked from those. Sessions that don't migrate stay on the host and in the data of Claude (third-party), the cloud-provider app.